**No opt-in needed for tool search through an LLM gateway**

Claude Agent SDK agents that connected through an LLM gateway once had to opt in to on-demand tool loading. On versions earlier than Claude Code v2.1.304, tool search stayed disabled in that setup except when `ENABLE_TOOL_SEARCH` held `true`, `auto`, or `auto:N`. From that version on, it is enabled by default with no variable required, although the gateway itself can refuse it. The setup in question is a gateway set with `ANTHROPIC_BASE_URL`.